One paragraph tells a school timetabling assistant to list every possible slot. Another, further down, tells it to suggest just one. The developer suspects more of these clashes hide in the prompt and that the clutter may slow the Claude API calls, but he doesn't want to pay for test runs yet.

`/claude-api prompt-audit` contains what he needs. Its pattern tables and its keep list are the reference for instructions that are dated, repeated or contradict each other. They can be applied by reading alone.

That is how `/claude-api latency-optimize` uses them when he asks whether the prompt can be shorter or cleaner and the prompt text is the lever. It runs the audit read-only and asks him nothing. The audit's billed checks don't run, and its full report and diff aren't produced. He gets brief findings inside the latency answer.